**A borrowed setup file breaks the bucket test**

Say a colleague passes along a setup file for Enterprise Frontier Safeguards (EFS, beta) storage and you deploy it. That copy can create roles under other names, which **Test setup** can't find. Delete the storage destination, connect another with a new bucket name, and deploy the **Connect storage** dialog's own file. A wrong AWS account ID or region also requires replacing the destination, and the AWS setup must have completed. These checks address "Anthropic could not assume the verify role" unless the bucket has fixed role names and has never passed.